**Two clients poll my MCP server for the same event with the same arguments. Do they count as one subscription lease or two?**

That depends on the principal, meaning the authenticated identity behind the request. A lease is the SDK's way of tracking a poll subscription so that it can fire the `on_subscribe` and `on_unsubscribe` hooks. SEP-3415 (MCP Events Extension, created 2026-10-05) keys it, in its non-normative SDK guidance, on:

```
(principal-or-null, eventName, canonicalHash(arguments))
```

Two callers with different principals get separate leases, even when the event name and arguments match. On an unauthenticated server there is no principal to tell callers apart, so all of them share one lease per `(name, arguments)`. A different event name or different arguments produce a different key and therefore a different lease.